A manufacturer is exposing one parts-catalog server, at `10.0.12.7`, to Claude. The platform engineer worries that a crafted request could steer the component in her cluster toward other machines on the private network.

That attack is server-side request forgery, and the proxy of an MCP tunnel in Claude Enterprise has a setting to limit it. In the Helm `values.yaml`, she adds an `upstream` key beside `routes` and puts an `allowed_ips` list beneath it:

```yaml
gateway:
  config:
    routes:
      search: http://10.0.12.7:9000
    upstream:
      allowed_ips:
        - 10.0.12.7/32
```

The list names the addresses that the proxy can reach, and it replaces the default private ranges. She should enter the narrowest IPv4 ranges that still cover every server she routes to. Here a single address is enough, and a second route elsewhere would need its range listed as well.